Gaps in traffic can cost cache hits when prompt caching is used with batched Claude requests. Cached prompt content has a lifetime of 5 minutes, and a continuous flow of requests keeps it from lapsing. Keeping that flow steady is one recommended way to improve the odds of a hit in the Message Batches API, along with putting identical `cache_control` blocks in every request.